**"Let the model choose" is a mode, not a level**

Handing Claude the decision about when and how deeply to reason is a thinking mode. Effort, by contrast, expects a level describing how much work to put into the response. Confusing the two produces this mistaken Python SDK argument for the Claude Messages API:

```python
output_config={"effort": "adaptive"}   # do not send this
```

A correct argument names a level, for example `output_config={"effort": "high"}`. The self-directed mode is called `adaptive`, and it relates to `thinking` only.